Keeping a pre-registered methodology from being edited without a record is the job of a plugin in the Claude marketplace. The user writes down the methodology ahead of time and seals it with a hash. From then on, edits to those frozen files are stopped by a hook that fires before tool calls, unless the change was first logged in the open. The plugin that does this is called MethodSeal.